**How to get from an idea to a running experiment with the Steadybit connector**

Steadybit's connector in the Claude marketplace lets Claude prepare and launch chaos experiments, which are tests that inject a fault into a system when they are started. These steps follow an experiment from design to launch.

1. **Check what already exists.** Claude can search and read existing experiment designs. The connector's tools include `get_experiment`, and for templates it has `list_templates` and `get_template`.

2. **Ask for ideas if the starting point is unclear.** According to the connector's listing, Steadybit's AI can suggest experiments tailored to a service and its weak points.

3. **Pick a way to produce the design.** One route is to describe the experiment in plain language and have Claude draft it. Another is to have Claude create it from one of your own templates. The tool list includes `draft_experiment`, `create_experiment` and `create_experiment_from_template`.

4. **Start the run.** The connector has a `run_experiment` tool. Starting an experiment is marked destructive, while read-only tools are annotated as read-only. The listing says that, because of this marking, Claude asks before injecting a fault, so expect a question at this step.

5. **Stop it if needed.** Claude can cancel runs as well as start them.

Reading designs, drafting, creating from templates, starting and cancelling are all things Claude can do through the one connector, and starting an experiment is the action the listing singles out as destructive.